The founder of a medical device startup has just generated a full study plan and wonders what he now holds and whether he can begin enrolling patients.

The final summary of the clinical-trial-protocol skill, in Anthropic's anthropics/healthcare GitHub repository, addresses both questions. This completion message, displayed after Step 5, lists:

- the intervention name, its type (device or drug) and its indication
- the protocol details: design, sample size, endpoints and duration
- all completed steps
- the location of the final deliverable, `waypoints/protocol_complete.md`
- the waypoint files, which hold the saved output of the steps, for reference

The summary also includes disclaimers that an FDA Pre-Submission, a biostatistician review and IRB approval are required. The skill describes its output as a preliminary protocol that does not constitute official FDA or IRB determination or approval, so the founder still has those reviews ahead of him.